To turn what people say in a Zoom Video SDK session on Linux into text, a typical approach starts by capturing each user's raw audio, provided per-user capture is supported. An automatic speech recognition (ASR) system then receives that audio. Returning the recognized text via chat or an external UI is an optional last step. This sequence is the one described in "Transcription (Linux)", an example in the Video SDK skill of the partner-built Zoom plugin for Claude, kept in the anthropics/knowledge-work-plugins repository on GitHub.